**One switch for leaving and restoring the Linked billing default**

A single switch moves an app in both directions between operator-only authentication, where the operator service account can bill linked customers on its own, and the stricter mode, where only a customer's access token bills them. On is the stricter mode, and off is the default. To reach it in the Claude Console, open the app's **Client authentication** tab and look under the operator service account; turning it on requires confirming in a dialog box. In the Claude Platform OAuth Beta Service, its label is **Disable operator-only tokenless authentication** and its API name is `disable_operator_only_auth`.